**I'm building a project-planning bot on Claude Opus 5.6 that gives schedule estimates to human teams. Anything special for the prompt?**

Say who does the work. When Claude Opus 5.6 estimates how long something takes, it usually assumes that it will carry out the task itself. For a bot whose users are the ones doing the tasks, that assumption produces estimates for the wrong worker.

A plain sentence in the prompt covers it, for example: "The tasks you estimate will be done by people on the user's team, so give durations for human work." If you are migrating from Claude Opus 5.5, add this check to your prompt review.